A library's web developer, Henrik, gave Claude a catalogue search function and explained it in two words: "search books". The calls that come back are often not what he intended.

The place to improve this in the Claude Messages API is the custom tool's `description` field. It is optional, but it should be as detailed as possible: the more information the model has about what the tool is and how to use it, the better it performs. Plain language in the description can also reinforce important aspects of the tool's input JSON schema.

```json
{
  "name": "search_catalogue",
  "description": "Search the library catalogue by author. Returns titles and shelf locations. The author field takes the surname only, for example Morrison.",
  "input_schema": {
    "type": "object",
    "properties": { "author": { "type": "string" } },
    "required": ["author"]
  }
}
```

Henrik's new text states the purpose, the return value and the surname rule.